**Q: Am I right that the Zoom Meeting SDK for Windows has a video element that follows the current speaker by itself, so I don't have to pick the user?**

Yes. It is the active speaker element, created in the video container with the type `VideoRenderElement_ACTIVE`. `CreateVideoElement` hands back a generic `IVideoRenderElement*`, which you convert with `dynamic_cast` to `IActiveVideoRenderElement*`. You position it with `SetPos`, display it with `Show()`, and call `Start()`, which begins auto-tracking the active speaker. The Custom UI example in the Zoom plugin (Anthropic's knowledge-work-plugins repository) writes it as follows:

```cpp
IVideoRenderElement* pElement = nullptr;
err = pVideoContainer->CreateVideoElement(&pElement, VideoRenderElement_ACTIVE);

IActiveVideoRenderElement* pActive = dynamic_cast<IActiveVideoRenderElement*>(pElement);
RECT activeRect = { 0, 0, windowWidth, (int)(windowHeight * 0.7) };
pActive->SetPos(activeRect);
pActive->Show();
pActive->Start();  // Begin auto-tracking active speaker
```